# Design note: a Compliance API delete worker for the new projects experience

This worker removes projects in the new projects experience, and their files, through two Compliance API calls:

```http
DELETE /v1/compliance/apps/projects/{project_id}
DELETE /v1/compliance/apps/chats/files/{claude_file_id}
```

**Pacing.** Both calls use the shared limit of 600 requests per minute per parent organization, and both also use a separate delete budget for the parent organization. Staying under 600 therefore does not rule out a 429. When the delete budget refuses a call, `retry-after` is `1`. The worker treats that as the shortest allowed wait and backs off exponentially on repeats.

**Server errors.** The worker sorts them by status, header and `error.details.error_code`:

| Response | Action |
| --- | --- |
| 500 with `x-should-retry: false` | Do not retry. The failure is deterministic and repeats identically. |
| 500 without that header, or 502, 504, 529 | Retry with backoff from 1 second, doubling up to 60 seconds. |
| 503 with no error code | Record that the delete might have run in part or in full, and retry as after a timeout. |
| 503 with code `deletion_not_run` and `x-should-retry: false` | Keep out of the transient retry path. |
| 503 with code `organization_data_location_unknown` | Keep out of the transient retry path. |

The last two rows are among the four exceptions to retrying Compliance API 503s as transient. The other two belong to different endpoints: certain local session 503s tied to an organization's settings or encryption key, and Security posture 503s, which can keep recurring for one organization.

**Client choice.** The Anthropic SDK respects `x-should-retry` automatically. If the worker uses a generic HTTP retry library that retries every 5xx, it must be configured to suppress retries whenever the header is `false`.